**Okay, honest question: if anyone can use the Claude Agent SDK and copy a prompt, what did AirOps build that's its own?**

AirOps built a governed environment on top of the SDK. It controls what an agent knows, how it plans, what it can act on via MCP, which brand and quality rules it follows, and how it coordinates with other agents and humans. CEO Alex Halliday accepted the point about prompts: "Prompts are portable. Any team can copy a good prompt." He argued that the harness governing how agents operate, the brand context they draw from, and the decision history they accumulate are what provide "compounding value to customers."